A security architect is reviewing an agent platform whose Model Context Protocol (MCP) client signs in through several identity providers. His question is whether an attacker could trick the client into treating a response as if it came from a different provider.

This is an OAuth mix-up attack, where a client ties an authorization response to the wrong authorization server, which can lead to token leakage or privilege escalation. SEP-2468, a Final MCP proposal created 2026-03-25, is a mitigation for it. Servers SHOULD include an `iss` (issuer) parameter in authorization responses, and clients MUST compare it with the issuer they expected, aborting the flow on a mismatch.

For his review, the security considerations of the `iss` mechanism itself are in RFC 9207 Section 4, and the MCP security best practices are a companion reference. Since the SEP is kept as a historical record, the current MCP specification gives the authoritative requirements.